Setup questions in the claude-for-legal plugins fall into two groups. Playbook positions, review framework, house style, supervision model and similar matters are kept per-plugin. Facts about the company are collected once: its name, industry, size, what it sells, the practice setting, jurisdictions, regulators, risk appetite and escalation names. The privacy-legal plugin's cold-start-interview skill, published by Anthropic, says that second group should not be asked again if it is already recorded in the shared profile, `company-profile.md`.